Marcus copied a working server file from a colleague into a fresh project, installed the Python package for the Model Context Protocol (MCP), and ran it. The program stopped on its very first line:

```python
from mcp.server.fastmcp import FastMCP
```

The same file runs on his colleague's laptop, so a version mismatch is the thing to check. The MCP Python SDK has two versions that name the server class differently. Version 1 calls it `FastMCP`, and version 2 renamed it to `MCPServer`. Code that imports `FastMCP` this way therefore fails when version 2 is installed.

To keep the file as it is, Marcus installs version 1 by using this package specifier, whose `<2` rules out version 2:

```
"mcp[cli]<2"
```

With version 1 in place, the import succeeds and `mcp = FastMCP("DocumentMCP", log_level="ERROR")` creates the server.